A market analyst wants an agent to work through a large comparison of suppliers that will take most of an afternoon. He'll be on a train with a patchy connection, and the job has many parts that could be done side by side.

Two features that Anthropic lists for Claude Managed Agents, its suite of APIs for building and deploying production-grade agents, apply here. The first is long-running sessions, which operate autonomously for hours, with progress and outputs that persist even through disconnections. A dropped connection on the train doesn't erase the work done so far.

The second is multi-agent orchestration, in which agents can spin up and direct other agents to parallelize complex work. An agent built on Managed Agents for the analyst's team could direct other agents to handle parts of the comparison at the same time.